Two teachers in the same elementary building compare how their reading lessons were broken into smaller skills. One teaches first grade and the other teaches fourth, and they wonder whether the sub-skills came from the same place.

Under the `k12-lesson-differentiation` skill in anthropics/k12-teacher-skills, they did not. For K-2 English Language Arts standards only, Claude is told to ask the Learning Commons Knowledge Graph for up to 5 sub-skill descriptions, using the standard's identifier:

```
find_learning_components_from_standard(caseIdentifierUUID)
```

For grades 3 and up, learning components are not yet available in the Knowledge Graph. The skill tells Claude to skip the call for those grades and draft the sub-skills from the standard statement itself.

In both cases the sub-skills serve as a check: all learning components must remain in scope across the below, at and above tiers.